**Where the AQUA workflow is entered**

A user who wants to begin a new project from an idea, or who simply says "aqua", needs a way into the staged AQUA workflow. These two situations, among others, are the intended uses of one particular component of the Aqua plugin in the Claude marketplace. It acts as both entry point and router for the workflow, and it is named `aqua`, without the suffix that stage components such as `aqua-deploy` carry.